A user who asks to "show details for release MS-12" in TestDino has given a counter-style ID rather than the release's internal ID. That value can be passed as it is, because the TestDino release tools take both forms in the same place. The `testdino-releases` skill, part of the TestDino plugin in anthropics/claude-plugins-community, lists this among its important details: the parameter that accepts either an internal ID or a counter-style ID like `MS-12` is `releaseId`.